**Keeping your own `screenshot` tool apart from the browser's**

An application might already define a custom tool called `screenshot` and then add Claude's browser use tool (`browser_toolset_20260801`), which has a member with that name too. A lookup table keyed on the tool name would send both kinds of call to one handler. Browser calls can be told apart because they carry `"toolset_name": "browser"`. The executor, your code that runs browser calls, should therefore dispatch each `tool_use` block on the pair (`toolset_name`, `name`).